**Am I right that `browser_toolset_20260801` is confined to the browser viewport and reads page structure there?**

You are right on both points. Anthropic's browser use tool, `browser_toolset_20260801`, is a client toolset that works inside the viewport of a browser, and that browser is one your own application hosts. Within it, the toolset reads four things:

- the accessibility tree
- elements
- forms
- tabs

Reading these is how an agent that only needs the web can take in a page directly, without depending on pictures of a whole desktop.